Amara edits a company newsletter. Her saved instructions for Claude began as a few steps, but pages of writing rules have since buried them, and those rules matter only when Claude is choosing wording.

Her instructions are a custom skill, a folder whose `SKILL.md` file Claude loads when a task matches the skill's description. Skills have an optional `references/` folder for longer background documentation. Claude reads a file there only when a step calls for it, so the material doesn't crowd `SKILL.md`.

Amara moves the writing rules into `references/voice-and-tone.md` and mentions the file by path at the step where Claude needs it:

```markdown
2. For wording, follow `references/voice-and-tone.md`.
```

The steps in `SKILL.md` stay short, and the detailed rules are read at the point where wording is decided.